A plant controller lines up August's production file against a pull from the ERP and finds a block of rows with no partner. She wonders whether someone keyed them in wrong.

The data-consolidate skill in the Claude for Manufacturing plugin sorts every failed join into one of eight mismatch classes, and her situation may be Class 7, "Date-window mismatch". It arises when two sources cover different date ranges. The skill's own illustration is a production export covering 1–31 August joined to an ERP pull covering 1 August to 3 September. Records in the days that only one side covers have no possible partner, however clean they are.

The skill treats this as "a coverage problem, not a data problem". Nothing in those rows needs correcting, because the two files simply stop on different dates.